**Hit rate dropped after a deploy. Where do I start?**

*We shipped a dozen changes to our Claude API integration last week, prompt cache reads fell off, and nobody knows which commit did it.*

Try cache diagnostics before you bisect commits. With that feature, the Claude API compares consecutive requests and reports where the prompt prefix diverged, the prefix being the leading part of the prompt that has to match exactly for a cache hit. Knowing which part differs points you to the change responsible.

Cache diagnostics automatically handles many of the manual troubleshooting steps, though not necessarily all of them. If misses continue, go through the checklist yourself: confirm that calls land within the cache lifetime (5 minutes by default) and that the cached content meets the minimum token count for your model and platform.